**I keep seeing "Rovo Chat" inside Jira. What is it, and which model is behind it?**

Rovo Chat is Atlassian's in-app assistant. Its job is to help customers move work forward inside Jira, Confluence and the other products in the Atlassian suite. According to Anthropic's Atlassian case study, it serves millions of users, and Claude is a base agent model for it, meaning Claude is one of the models it runs on. Atlassian has exposed thousands of tools and skills, and part of the work in Rovo Chat is choosing the right ones from among them.